**Q: What am I supposed to do with "Claude's approval still stands; dismiss it"? I assumed Claude would take back its own review.**

This title on the **Claude Approvals** check appears when GitHub didn't let Approvals dismiss Claude's review, so a person has to do it. Dismiss Claude's review on the pull request yourself, or, if you aren't allowed to, ask someone who may dismiss reviews on that branch.

It is one of the titles where Claude Approvals is waiting for a person, so the next move belongs to you or a teammate. Outside observe mode, GitHub lists the check among its pending checks and marks it **Action required** while it waits.